An interior designer, Celeste, avoids opening her finance spreadsheet because the cramped grid and loud colors put her off. She would check her numbers more often if the file looked like something she had designed herself.

When she asks Claude to build a spreadsheet dashboard from her invoices, the prompt can describe the look as well as the content. One example of such a direction: "Make this a sophisticated financial dashboard with a 'quiet luxury', editorial aesthetic—muted sage green accent, abundant whitespace, restrained typography." That sentence sets a mood, an accent color, spacing and type treatment, and Celeste can swap in her own preferences for each.

To judge the result, she downloads the file and opens it. The preview in the chat with Claude shows only the basic data structure, and the formatting and typography appear in the file itself.